**How to follow a Smart Reports template through the Compliance API**

A Smart Reports template is something an organization admin saves so that reports can be started from it. A Smart Report itself is an aggregate analysis of the organization's usage over a date range. Three activity types in the Compliance API feed trace a template's life.

1. Request the three types with the `activity_types[]` filter, which cannot be combined with `exclude_activity_types[]`:

```
GET /v1/compliance/activities?activity_types[]=claude_insights_report_template_created&activity_types[]=claude_insights_report_template_updated&activity_types[]=claude_insights_report_template_deleted
```

2. Keep paging until `has_more` is `false`, because a page can hold fewer than `limit` activities while more remain.

3. Group the results by `template_id`. All three types require this field, with values such as "itpl_01HX...".

4. Treat `claude_insights_report_template_created` as the beginning. It means that an organization admin saved a new template.

5. Order the edits by `version`. Each `claude_insights_report_template_updated` activity records an admin saving changes, and its required `version` number is the template's version after that save. Numbering starts at 1 for the template's first save and rises by one with every later save, so an update carrying `version` 4 reflects the fourth save.

6. Close the history at `claude_insights_report_template_deleted`. An organization admin has permanently deleted the template. The deletion does not remove reports: any that were already started from the template are kept.

Of the three types, only the update activity has a `version` field. The creation and deletion activities identify the template by `template_id` alongside the `actor` and the optional `id`, `created_at`, `organization_id` and `organization_uuid`.